An operations assistant fetches application logs through a function that the developer wrote. The function returns the whole log, yet the agent misses errors that are plainly in it. Another function returns entire equipment manuals, and some sessions end right after it runs.

Both symptoms match how a self-hosted Claude Managed Agents server treats oversized content. Long text in a custom tool result is cut, and no warning is given. Large documents and search results can end the session altogether.

The log tool should return only what the agent needs, for example the lines around a failure instead of the full file. The manual lookup should send documents and search results that are small enough to fit the model's context window, such as a single relevant chapter.